Raj, a systems administrator at a construction firm, needs to remove the synced list of employees that the old login service fed into Claude. He hesitates over the delete button, concerned that staff will lose their accounts along with the list.

That list is the SCIM directory, which holds the users synced from the identity provider. When a Claude or Claude Console organization that already has single sign-on switches providers, the directory is deleted with "Manage SCIM" > "Delete Directory." The step applies only if the organization uses SCIM.

The order is what protects the accounts. Raj deletes the directory after the provisioning mode has been set to "Invite only" on all connected organizations. In invite only mode, deleting the directory does not trigger directory sync events, including user deprovisioning. He confirms the mode on the "Identity and access" page first and then deletes the directory.